A developer running an internal assistant for a newsroom has locked Claude's Slack configuration. She then sees that three editors changed the instructions in their group chat, and that an engineer moved a channel onto the company's own runners. She suspects the lock is broken.

Both edits are exceptions built into Claude Tag read-only mode. While the mode is on, manual changes to `instructions` or `model` are refused unless someone makes them in Slack on a group direct message. The editors' change fits that case; the same edit on a channel would be refused.

Manual changes to the environment, `environment_id`, are also refused, except to start or stop using a self-hosted runner pool. The engineer's change was that exception. These rules accompany the Claude Tag API, which is in beta and limited to Claude Enterprise organizations.